# The MCP Client and Its Role in an Application

The Model Context Protocol (MCP) connects an application to outside tools through two components. An *MCP server* provides the tools; one example is an MCP server for GitHub. An *MCP client* sits inside your own application server, which is the backend that receives users' questions and calls Claude. The client is the communication bridge between your application server and MCP servers, and it serves as the access point to every tool that an MCP server offers.

Whenever the application needs external functionality, the MCP client takes care of the message passing and the protocol details. A developer can therefore concentrate on application logic and still make use of external tools and services. The application server asks the client for a list of tools, or asks it to run one, and the client conducts the conversation with the MCP server.

That conversation has two aspects, the channel and the messages. MCP is *transport agnostic*, which means that the client and the server are not tied to a single communication method and can talk to each other in several different ways. The messages, on the other hand, are specific types defined in the MCP specification, and they are exchanged once the client and server are connected. Developers mostly work with two request and result pairs:

- `ListToolsRequest` and `ListToolsResult`, which concern the tools that are available.
- `CallToolRequest` and `CallToolResult`, which concern running one of those tools.

In both pairs the MCP client sends the request and the MCP server sends back the result. These two pairs are the main message types a developer meets, not necessarily the only ones the specification defines.